**Q: Hit versus miss in Claude's prompt cache: what does the API actually do in each case?**

For a request with prompt caching enabled, the Claude API first checks whether the prompt prefix, meaning the content up to the cache breakpoint, is already cached from a recent query. A hit means it is. The API uses the cached version, which reduces both processing time and cost. A miss means no such entry was found. The API then processes the full prompt and caches the prefix once the response starts. For example, if you send a long product manual with a question and nothing is cached yet, that call is a miss. A second question shortly afterward with the same prefix can be a hit.